`claude_code_self_hosted_runner_memory_available_bytes` is a Prometheus metric that the Claude Code self-hosted runner, the process executing cloud sessions on your hosts, reports on Linux. It approximates the memory left before the kernel kills processes and requires Claude Code v2.1.347 or later. The runner logs `memory is running out` when the value drops below 10% of `claude_code_self_hosted_runner_memory_limit_bytes`, the memory limit of the runner's container or machine. Respond by lowering `--capacity` or adding memory. Self-hosted environments are in public beta on Team and Enterprise plans.